Earlier thinking is withheld from the summarizer in one combination on the Claude API: threshold compaction, custom instructions, and a model with preserved thinking, meaning one that validates replayed thinking blocks against the preceding conversation. A team that writes its own summary prompt and still wants prior reasoning considered has an alternative whose summarizer reads everything, thinking included, with default or custom `instructions` alike. That alternative is on-demand compaction, the beta `compact-2026-09-04`.